A prompt engineer is testing two wordings of a request on the Claude API, back to back, to see which costs less. Both share one long system prompt, and she worries that the second call could look cheaper only because it ran after the first and reused earlier work.

The Claude Cookbook cost optimization guide, published in August 2026, handled this with a per-call nonce, a value that is different on every call, placed at the very start of the system prompt. Every variant then starts cold, and only the prompt under test differs. Its Python helper used a nanosecond timestamp, with `MEMO_SYSTEM` as the shared system prompt:

```python
import time

def memo_system(suffix=""):
    return f"(output demo {time.time_ns()})\n\n" + MEMO_SYSTEM + suffix
```

She passes `system=memo_system()` in each `client.messages.create` call, keeps the model and `max_tokens` identical, and compares the resulting costs.